Views of a shared Claude chat snapshot are logged even when they are public and unauthenticated, and authenticated views use the same activity type: `claude_chat_snapshot_viewed`. The Claude Compliance API also marks both ends of a share in its `GET /v1/compliance/activities` feed. Sharing or creating the snapshot yields `claude_chat_snapshot_created`, and unsharing or deleting it yields `claude_chat_snapshot_deleted`.